Marking every history event as seen is a mistake when merging a Claude Managed Agents session's event history with its live stream. Some listed events are waiting in the queue, and the stream will deliver them after processing. If their IDs were already in the dedupe set, the client would throw away that later delivery. The fix is to ignore queued history events entirely, neither handling nor recording them. They are recognized by having no value in the `processed_at` field.